**Q: My request logs show a POST when my Go code updates an organization plugin. I expected PATCH or PUT. Is the Anthropic SDK doing something wrong?**

No, POST is the correct verb. In the Anthropic Go SDK, the beta method `client.Beta.Organization.Plugins.Update` sends POST /v1/organizations/plugins/{plugin_id}. Reading a plugin uses the same path with a different verb: `client.Beta.Organization.Plugins.Get` sends GET /v1/organizations/plugins/{plugin_id}.

Each takes a context, the plugin ID string and its own params type, which is `anthropic.BetaOrganizationPluginGetParams` for `Get` and `anthropic.BetaOrganizationPluginUpdateParams` for `Update`. Both return `*anthropic.BetaPlugin` and an error.

```go
current, err := client.Beta.Organization.Plugins.Get(ctx, pluginID, getParams)
updated, err := client.Beta.Organization.Plugins.Update(ctx, pluginID, updateParams)
```